Update your SDK or `ant` CLI to the latest version, if you use one, before requesting a Claude Enterprise report by project tag from the Usage and Cost Analytics API, a beta feature. You also need access to project tags, the labels that organizations put on claude.ai projects. To learn who has that access, how tags are set up, and which products record a project, read the support article titled "Track spend by cost code with project tags."